Telling a meeting request from a video request is a keyword job in the Zoom plugin's example `zoom-general` router, published in the knowledge-work-plugins repository. The phrases "meeting sdk", "embed meeting", "join meeting ui", "client view" and "component view" set `meetingEmbed`. The phrases "video sdk", "custom video", "attachvideo" and "peer-video-state-change" set `customVideo`. A longer list marks a custom meeting interface, and it shares "component view" with the embed list, so that phrase raises both meeting flags. The signal driven by the longer list is `meetingCustomUi`.

```ts
meetingCustomUi: hasAny(q, [
  'custom meeting ui',
  'custom zoom meeting ui',
  'custom meeting video ui',
  'custom video ui for meeting',
  'zoommtgembedded',
  'zoomapproot',
  'embeddable meeting ui',
  'component view',
]),
```